Single-player AI is the term that Claude Academy's course "Building effective human-agent teams" uses for a setup in which each member of a team uses AI on their own. The course likens it to putting on a super suit at work. The benefit is speed: the person wearing the suit finishes their own tasks faster. The cost is that information can easily become siloed, staying with one person and out of view of the rest of the team.